During a release, an insurance-software team's pipeline got a `503` while adding an allowed domain for Claude in Slack. The change history showed a matching event, so the pipeline marked the step done, but the domain was missing.

After a `503` on a request that changes a Claude Tag Bundle (the attachable set of instructions, repositories, plugins, credentials and domain entries), the Activity Feed might not match what was stored:

* A credential or domain entry request can record events even if nothing was stored.
* A plugin request might record no event.
* A repository request can record an event whose list of repository changes is empty.

The pipeline should check the Bundle itself by reading its repository lists, plugin list, credential list or domain entries. This applies to the Claude Tag API, a beta for Claude Enterprise organizations only.